**`PowerShell started no program` in a Claude Code hook error**

`PowerShell started no program` can appear in a Claude Code hook error on Windows without Git Bash. It means the command hook ran in PowerShell and its `command` held only quoted strings, such as `"command": "\"C:\\Tools\\guard.exe\""`. PowerShell prints such a string rather than executing it. When printing is the intent, for example to output JSON, set `"shell": "powershell"` on the hook, and it exits 0:

```json
{
  "type": "command",
  "command": "\"checks passed\"",
  "shell": "powershell"
}
```